The employment-legal plugin, part of the anthropics/claude-for-legal GitHub repository, introduces itself through an orientation in its cold-start-interview skill, given after the user picks quick or full setup. That orientation says the plugin maintains three things. The first is a practice profile, which holds the jurisdictional footprint (the states and countries with employees), termination flags and handbook references. The second is a leave register with deadline alerts. The third is an investigation case file structure.